# Diagnostic checklist: Claude Tag can't find a Slack message

When Claude Tag, the Claude app for Slack, fails to find a message through workspace search, work through these checks in order.

**1. Does the channel you're asking from include a guest?**
Workspace search is unavailable in any channel that includes a Slack guest. The value of **Channels Claude can search** makes no difference there. Ask again from a channel without guests.

**2. Is the message in a private channel?**
Neither **All public channels** nor **Only channels Claude is in** adds private channels to workspace search, so changing the setting won't surface the message.

**3. Which value applies in the channel you're asking from?**
The most specific scope with a value wins. Look at the channel's page first, then the workspace's page, then the **Slack** page, which stays on **All public channels** until it's changed. A channel or workspace page showing **Inherit** takes its value from the level above.

**4. Does the value resolve to Only channels Claude is in?**
If so, Claude can't find messages in public channels it hasn't been added to, and its answers can miss context that your team assumes it has. Most organizations can stay on **All public channels**.

**Fixing one channel.** A value set on a channel replaces the inherited value in either direction. Setting the channel to **All public channels** restores search across the workspace's public channels even while its workspace remains on **Only channels Claude is in**. The change requires an Owner of your Claude organization, and it's made in the **Channels** group on the **Advanced** tab of the channel's page under **Claude's access > Channels**.